A logistics company uses Claude for shipment support, and its platform team has started sketching a script to confirm that the Access Transparency events it reads were never altered. Anthropic already publishes that tool. `axt-verify` is the open-source verifier for the Access Transparency transparency log, the signed, append-only record of those events served through the Compliance API. The log is in beta and is available to eligible customers with Access Transparency enabled.

The verifier is a single Go binary that runs on the team's own infrastructure. Installing it takes Go 1.27 or newer:

```bash
go install github.com/anthropics/axt-verify/cmd/axt-verify@latest
```

Writing a custom verifier remains an option. The log follows the C2SP tlog-tiles format, an open specification for serving a log as signed checkpoints plus tiles of hashes and entries. A team that needs its own implementation should build on a tlog-tiles library that supports ECDSA note keys.